An Android developer's real-estate app, which offers Zoom walkthroughs of homes, keeps crashing in the Zoom SDK. She needs a likely culprit and a way to watch the crash happen. According to the Zoom plugin's "SDK Logs & Troubleshooting" reference in Anthropic's knowledge-work-plugins repository, a Zoom SDK crash may be caused by having ProGuard enabled, and the solution is to disable ProGuard/R8 for Zoom SDK classes. Two keep rules in `proguard-rules.pro` do that, one for classes and one for interfaces under `us.zoom`:

```
-keep class us.zoom.** { *; }
-keep interface us.zoom.** { *; }
```

To check for crashes in logcat, the Android log output, the reference gives this command:

```
adb logcat -s ZoomSDK:V
```